**Claude ran `cd build` through my bash tool handler, and the next command acted as if it were back in the original folder. I start a fresh shell for every call. Is that wrong?**

That design is the cause. The Claude API bash tool expects your application to keep a single bash process running across tool calls. With one long-lived process, state carries forward: the working directory, the environment variables, and any files a command creates are all still present when the next command runs. A new shell per call loses the `cd` and any exported variables. Start the process once, then feed every command that Claude requests into that same session.